One file in a vinyl-record shop's backend does two jobs. It queries a shipping carrier for rates using `httpx`, and it configures the Claude client that writes album blurbs. The carrier code works and the developer would like to leave it untouched while adopting the `anthropic` Python SDK 1.x.

SDK 1.x needs its HTTP objects from `httpx2`, the maintained fork of `httpx`. In a mixed module, both packages are imported side by side, and only the objects bound for the SDK switch:

```python
import httpx
import httpx2
from anthropic import Anthropic

carrier = httpx.Client()  # shipping rates, unchanged
client = Anthropic(timeout=httpx2.Timeout(60.0, connect=5.0))
```

`httpx` remains in the declared dependencies because the carrier calls rely on it. That entry is justified only while something other than the SDK uses it, so it goes if the carrier code is ever removed.